**Our Claude Code job in GitLab runs fine and edits files, but it never manages to post a comment or open a merge request. I suspect token permissions. What kind of token does it need?**

Permissions are a good suspect. For Claude Code in GitLab CI/CD, which is in beta, you have two ways to give the job the access it needs. One is to make sure `CI_JOB_TOKEN`, the job's token, has sufficient permissions for the project. The alternative is to use a Project Access Token that carries the `api` scope. If the token checks out and the job still can't comment or open merge requests, look at whether `mcp__gitlab` is listed in `--allowedTools` and whether the job has the merge request context.